Priya, a backend developer, keeps a text file of long prompts that she pastes into Claude Code whenever she wants a review or help chasing a bug. She wonders whether something ready-made exists that can still adjust to her unusual repository layout.

Claude Code ships with bundled skills, which are prompt-based playbooks such as `/batch`, `/code-review`, `/debug`, and `/loop`. She runs one by typing its name in the prompt, for example `/code-review`.

A bundled skill hands Claude a detailed prompt and leaves Claude to orchestrate the work. That is why it can read files, spawn agents, and adapt to her codebase. Built-in commands such as `/clear` or `/model` work differently: they execute fixed logic. For open-ended work that depends on what the repository contains, a bundled skill is the kind Priya wants.